During code review, Jun notices a gap in his team's Model Context Protocol (MCP) server for podcast production. The tool that converts recordings verifies the path it receives, but the tool that lists folder contents does not, and a third tool verifies only after it has opened the file.

The team's checks enforce MCP roots, the files and folders on the local machine that the server has been granted access to. The MCP SDK does not enforce root restrictions automatically, so the team wrote `is_path_allowed()`, a helper that returns true or false depending on whether a path falls within an approved root. That helper belongs in any tool that accesses files or directories, and the call comes before the actual file operation. Jun asks for two fixes: add the check to the folder-listing tool, and move it to the start of the third tool.